A junior engineer starts her new transcription server, sees it sit idle, and assumes that she forgot code that goes looking for live meetings. Her server uses Zoom Realtime Media Streams (RTMS), where waiting is the expected state. The `zoom-rtms` skill in the partner-built Zoom plugin describes the kickoff model: the backend waits for RTMS start webhook events, which are notifications sent to its endpoint, and only then starts stream processing. With the JavaScript SDK, the handler ignores other events and joins on a start event:

```javascript
import rtms from "@zoom/rtms";

const RTMS_EVENTS = ["meeting.rtms_started", "webinar.rtms_started", "session.rtms_started"];

rtms.onWebhookEvent(({ event, payload }) => {
  if (!RTMS_EVENTS.includes(event)) return;

  const client = new rtms.Client();
  client.join(payload);
});
```

Her Zoom app must subscribe to the start event for the product she uses, such as `meeting.rtms_started` for meetings.